# Glossary: Cost-Control Terms on Claude Platform

**Free win.** A change that lowers spend while output quality holds. Prompt caching, trimming unneeded tokens, auditing prompts and batch processing belong here.

**Tradeoff lever.** A setting that gives up intelligence to save money, or pays more to gain it. For a single Claude model there are five: which model you call, the effort level, re-running failed tasks at a higher setting, budgets and caps, and an elapsed-time clock. If a newer version of your model exists, test that upgrade before anything else in this group. If none exists, begin with an effort sweep.

**Effort sweep.** Running your own tasks on your current model at several effort levels, such as `low`, `medium` and `high`, and comparing cost and quality.

**Batch API.** The asynchronous way to send Claude requests. Each token is billed at half price, cached tokens included, and the results may come back at any moment inside a 24-hour window. Most other cost levers work together with it. The three exceptions are fast mode, message threads and Claude Managed Agents sessions.

**Unattended agent work.** Jobs that run with nobody watching: evaluation runs, backfills, and scheduled jobs such as an issue-triage agent that runs on a recurring timetable. For this kind of work, batching ranks second among the free wins, behind prompt caching alone.

**Prompt audit.** A review of prompts against the model that actually receives them. Do it today for the model in production, and repeat it at every model change. Model generations differ in how they respond to prompts, so a long-lived prompt collects wording aimed at models you have stopped using.